A museum's exhibit designer has a PDF catalog and needs its pages as picture files: the whole document at a set resolution, the opening three pages in finer detail, and a JPEG set for the website. The poppler-utils tool pdftoppm converts PDF pages to images and covers all three jobs. The pdf skill's REFERENCE.md in Anthropic's anthropics/skills repository gives these commands:

```bash
pdftoppm -png -r 300 document.pdf output_prefix
pdftoppm -png -r 600 -f 1 -l 3 document.pdf high_res_pages
pdftoppm -jpeg -jpegopt quality=85 -r 200 document.pdf jpeg_output
```

The first makes PNG images at resolution 300, set with `-r`. The second raises the resolution to 600 and uses `-f 1 -l 3` to limit conversion to pages 1 through 3. The third makes JPEGs at resolution 200, with the quality set to 85 through `-jpegopt quality=85`.